# How to create a release agent for async tools (Python)

This procedure prepares an agent for async tools in Claude Managed Agents (beta, header `managed-agents-2026-04-01`). Async tools let your client message the agent while a slow custom tool runs in the background.

**1. Check the prerequisites.** Install the latest SDK version, make a credential available where the SDK can find it (a CLI sign-in works), and have an agent environment ready.

**2. Create the agent.** Give it one custom tool, `deploy`, which takes a required branch name:

```python
from anthropic import Anthropic

client = Anthropic()

agent = client.beta.agents.create(
    name="Release Agent",
    model="claude-opus-5-6",
    tools=[
        {
            "type": "custom",
            "name": "deploy",
            "description": "Deploy a Git branch to staging",
            "input_schema": {
                "type": "object",
                "properties": {
                    "branch": {"type": "string", "description": "Branch name"},
                },
                "required": ["branch"],
            },
        },
    ],
)
print(agent.id)
```

**3. Save the agent's ID.** The value in `agent.id` begins with `agent_`.

**4. Create a session for the agent with async tools turned on.** Save its ID too. Session IDs begin with `sesn_`, which makes the two kinds easy to tell apart. Calls that send or stream session events take the `sesn_` value.

**5. Note the tool's permission.** Because `deploy` is a custom tool created through the API, its default permission is `always_allow`. That matters for the client you write next: a program that starts a tool the moment its `agent.custom_tool_use` event arrives, with no check of the call's permission outcome, is suitable only for tools on `always_allow`.